A data engineer named Tomasz tried to send a spreadsheet export to the Claude API by pasting its text into a JSON body, and he isn't sure where the actual contents belong in the request.

For the Claude API's Upload File endpoint, `POST /v1/files`, the contents go in a form-data body parameter named `file`, and its format is binary. With curl, the `-F` flag builds the form part, and the `@` prefix points to a path on disk:

```bash
curl https://api.anthropic.com/v1/files \
    -H 'Content-Type: multipart/form-data' \
    -H 'anthropic-version: 2026-10-21' \
    -H "Authorization: Bearer $ANTHROPIC_API_KEY" \
    -F 'file=@/path/to/file'
```

Tomasz swaps `/path/to/file` for the location of his export and drops the JSON body entirely.